**Q: Which mapping labels in the litigation-legal `/claim-chart` skill work for both infringement and invalidity charts, and what does each mean?**

A: Six labels in the `/claim-chart` skill from Anthropic's litigation-legal plugin apply to both chart types:

- `literal`: the claim language reads on the accused feature or the prior-art disclosure.
- `literal-construction-dependent`: the mapping is literal under one construction and fails under another.
- `partial`: some of the element is present.
- `not-found`: the element is not present.
- `needs-evidence`: the available material doesn't settle the question.
- `construction-dependent`: the result turns on how a disputed term is construed.

Claude is told to choose a label when it characterizes each mapping in Step 3 of the patent workflow.